**A one-time handshake at connection start seems cheap to me. What was the objection to it in MCP?**

The objection in SEP-2575, the Model Context Protocol proposal "Make MCP Stateless" created on 2025-06-18, concerned what the initialization handshake left behind. First, requiring it forced the establishment of state that was expected to persist for all later communication between client and server. Second, bundling several negotiations into a single initialization phase implied a link between them, particularly between exchanging capabilities and a mandatory connection lifecycle.

The proposal's Motivation section describes the operational cost of that state. A simple round-robin load balancer can't be used, and if the server instance holding a session fails, the client must reconnect and repeat the whole handshake. The SEP is Final and historical, and the current MCP specification is authoritative.